Two different situations share status 429 on the Claude Messages API: the monthly spend cap, whose error code is `enforced_spend_limit_reached`, and every other 429. A batch script that should stop for the first and react differently to the rest needs the right `except` order in the latest Anthropic Python SDK. The code-specific class goes on top, and the class for the status, `anthropic.RateLimitError`, goes below it. In the reverse order, the status branch would take the spend-cap error too.

```python
client = anthropic.Anthropic()

try:
    client.messages.create(
        model="claude-opus-5-6",
        max_tokens=1024,
        messages=[{"role": "user", "content": "Summarize this ticket"}],
    )
except anthropic.EnforcedSpendLimitReachedError:
    print("Stopping: spend cap")
except anthropic.RateLimitError:
    print("Some other 429")
```